The Notion connector, listed in the Claude marketplace, has a group of tools whose names refer to databases, data sources and views:

```
notion-create-database
notion-query-data-sources
notion-query-multiple-data-sources
notion-update-data-source
notion-create-view
notion-update-view
```

One of these names concerns a database, three concern data sources and two concern views. The connector also lists a tool for meeting notes, `notion-query-meeting-notes`.